A developer posted a short thank-you note as a GitHub issue, saying how much she liked a recent release. She wonders whether a duplicate finder would attach a list of similar issues to it.

Under the dedupe command in the anthropics/claude-code repository (`.claude/commands/dedupe.md`), Claude is told to stop before searching in such a case. Step one has Claude use an agent to check three things: whether the issue is closed, whether it does not need to be deduped, and whether it already has a duplicates comment that Claude made earlier. The command gives two examples of an issue that needs no deduping: broad product feedback without a specific solution, and positive feedback.

If any one of the three is true, the instruction is "do not proceed." Her thank-you note is positive feedback, so it falls under the second check.